QuickStart, the accounting plugin in the Claude marketplace, includes three preference tools and three attachment and file tools. The preference tools are `discover_preferences`, `read_preferences` and `set_preferences`. The attachment and file tools are `list_record_attachments`, `set_record_attachment` and `upload_temporary_file`. Together these six account for a quarter of the 24 tools shown on the plugin's listing.